**An unattended job whose host has gone**

Before lunch, Fatima left Claude Code updating test fixtures in a background session, meaning a session she had sent off to run while she did other things. On her return she finds this line instead of progress:

```
terminal host process died — press Enter to restart
```

The same problem can also be worded as `This session's terminal host process died`. Either text is a background session error in Claude Code, and it means that the terminal host process belonging to the session has died. The first wording carries its own instruction: pressing Enter restarts it. Fatima sees that form, so she presses Enter. The second wording reports the dead process without naming a key to press.